A test that compares a captured live stream with a session's stored history will find two event types on one side only. In Claude Managed Agents (beta), the events that preview assistant text during generation exist solely on the live SSE (Server-Sent Events) stream. Fetching `GET /v1/sessions/{id}/events` or any thread's event history will not return them, and fragments that a client failed to receive cannot be re-requested. The two unpersisted types are `event_start`, which announces the previewed event, and `event_delta`, which carries incremental text.